A dog-walking marketplace stores each pending connection in the visitor's session. People start connecting from Claude, approve the sign-in, and come back to a server that no longer knows what they were doing.

During sign-up from your connector, part of the signing in with Claude beta, a request from Claude that is gone on return points to session handling. There are two things to inspect.

The first is the session cookie. If it is set to `SameSite=Strict`, change it to `SameSite=Lax`.

The second is what the server does at login. If the marketplace resets the session at that moment, its code has to carry Claude's request over to the new session.